Anthropic's Enterprise AI Transformation Guide recommends conducting a post-mortem once each AI pilot concludes, starting with the numbers and then moving beyond surface metrics. It says "anecdotal" proof points are often more informative. Its examples are moments when users discovered unexpected benefits, friction points that emerged in practice, and workarounds teams invented when the technology didn't quite fit their workflow.